**Q: Can I branch off a running Claude Code cloud session by adding `--fork-session` to my `--cloud <session-id>` command? I tried and it errored. Did my prompt go through anyway?**

No on both counts. The `--fork-session` flag can't fork a cloud session, and Claude Code stops with this error:

```text
--fork-session can't fork a cloud session, so nothing was opened or sent.
```

As the text says, no session was opened and your prompt wasn't delivered. If what you want is to get the message to the existing cloud session, remove `--fork-session` and run:

```bash
claude -p "your message" --cloud <session-id>
```

That sends your message to the original session.